**I'm writing a function that cleans up a request whenever our router picks another Claude model. Do the preserved-thinking beta header and `block_binding` belong on the list of things to delete?**

Neither does. Keep the `block_binding` object and its beta header in place when a Claude API conversation changes models midway. Whether the object is accepted depends on the request's `thinking` type: it works wherever that type allows it. On every Claude model that runs the check on replayed thinking blocks, that type is `adaptive`. So the thing to review per model is the `thinking` configuration, which each model in the route has to accept. A model that rejects it answers with a request-validation 400 whose text names the field.